One ID serves both replies that a client can send for a custom tool call in Claude Managed Agents: the `id` of the `agent.custom_tool_use` event. The key it goes under depends on the reply, so check the event type when you build the object.

```typescript
const decision = { type: "user.tool_confirmation", tool_use_id: event.id, result: "allow" };
const output = {
  type: "user.custom_tool_result",
  custom_tool_use_id: event.id,
  content: [{ type: "text", text: "All 42 tests passed." }],
};
```

As the TypeScript above shows, approving or denying puts the ID in `tool_use_id`, while returning output puts it in `custom_tool_use_id`.